A backend developer reviewing a colleague's fork needs to know how a typed message gets out of the browser and how the reply comes back. In Anthropic's road trip planner quickstart, built on Claude Managed Agents, the two directions use separate routes.

Outbound, the browser calls `POST /api/chat`, which calls `sessions.events.send(user.message)` to add the message to the session. Inbound, the browser opens one EventSource, its connection for server-sent events (SSE), to `GET /api/stream`. That route, in `src/app/api/stream/route.ts`, is a thin SSE proxy to the session's event stream:

```
GET /v1/sessions/{id}/events/stream?event_deltas[]=agent.message&event_deltas[]=agent.thinking
```

The two `event_deltas[]` parameters request previews of the reply and of extended thinking starting. The proxy sits in between so that the API key stays out of the browser.